**What comes back when an org invite succeeds? I need to write a type for the response.**

A successful call to the Claude API's Create Invite endpoint (POST `/v1/organizations/invites`) returns HTTP 200 with an `OrganizationInvite` object of ten fields:

- `id`: the invite's ID
- `type`: always `"invite"`
- `email`: the invitee's address
- `role`: the user's organization role
- `status`: `accepted`, `deleted`, `expired` or `pending`
- `invited_at` and `expires_at`: creation and expiry times as RFC 3339 datetime strings
- `accepted_at`: acceptance time, or null
- `created_by`: who sent the invite, or null if the sender isn't recorded
- `rbac_group_ids`: RBAC group IDs recorded on the invite in Claude Enterprise organizations, `[]` when there are none

Make `accepted_at` and `created_by` nullable in your type.